The head of engineering at a small software company shares hiring with a recruiter and two team leads. Before proposing a new tool, he wants to know whether it is pitched at one recruiter or at everyone involved, and what benefit is claimed.

Breezy HR MCP, a plugin that connects Claude to a Breezy Hire instance, addresses this in its Claude marketplace listing. The listing states: "This conversational approach streamlines and simplifies recruiting functions across your hiring team." The conversational approach refers to completing tasks in natural language, such as viewing candidate and position data, emailing candidates, and analyzing hiring pipelines and workflows. The stated scope is the hiring team, which in his case means all four people. When he passes this on, he should present the streamlining and simplifying as the listing's own claim about the plugin.